A data journalist has spent a week downloading large archive files from different public agencies, and no two files use the same layout. He wonders whether anyone has already done the cleanup. Twinkle Hub, listed in the Claude marketplace, is built around that problem. According to its listing, public records are scattered across hundreds of agencies in inconsistent formats and are often available only as bulk downloads. Twinkle Hub's answer has three steps: it fetches the records, normalises them and indexes them. The result sits behind one consistent interface, which the listing summarises as "Official open data, made queryable." For records within its coverage, the journalist can query that interface instead of handling each agency's download himself.